**Timing a reminder between orientation and commitment**

A reminder to consult the advisor can land once the executor model has got its bearings on a task yet has not settled on an approach. Sending it just before the second assistant turn typically hits that window. Anthropic's Python agent loop for Claude Platform's advisor tool (beta, header `advisor-tool-2026-03-01`) stores this turn number, 2 by default, in the client-side constant `NUDGE_TURN`, and sends the reminder only when the advisor model is still uncalled:

```python
NUDGE_TURN = 2
# inside the loop, after appending tool results:
if turn == NUDGE_TURN - 1 and not advisor_called:
    messages.append({"role": "user", "content": NUDGE_TEXT})
```